Rosa's nightly script branches an agent conversation, and sometimes it crashes before saving the branch's identifier or running the next step.

The cause is how the Claude Agent SDK reports failures. A single-shot `query()` call yields an error result and then raises in Python or throws in TypeScript. A call that forks a session, meaning it creates a new session from a copy of another, belongs inside try/except or try/catch:

```python
forked_id = None
try:
    async for message in query(
        prompt="Outline an alternative",
        options=ClaudeAgentOptions(resume=session_id, fork_session=True),
    ):
        if isinstance(message, ResultMessage):
            forked_id = message.session_id
except Exception as error:
    print(f"Session ended with an error: {error}")
```

When the failure was an error result, the loop has already stored the fork's ID by the time the exception arrives. Connection or process failures are different: they yield no result message, so in this Python loop `forked_id` stays `None`, and Rosa's script should check for that.